**Q: Retrying failures at higher effort saves money, so the same trick should work for output caps, right? Start small, bump `max_tokens` on truncation?**

The analogy breaks down. `max_tokens` limits one Claude response invisibly to the model, and you pay for tokens generated, not for the cap. A small cap therefore doesn't make the model more frugal; it just cuts off turns that needed the room, and those are still billed.

Retrying capped attempts rarely helps. At the same cap, most fail again. At a higher cap, you pay for the wasted first attempt on top of the new one. For agentic work on the Claude API, start at 64,000, or at the 128,000 maximum when one cut-off attempt is costly, and save money through effort instead.